`unsent` is the list of closing results that Anthropic's Python loop for async tools (Claude Messages API) builds in its `finally` block. Async tools let an application answer a slow call with `"status": "running"` and report the outcome later. Finished calls contribute their real final results, and unfinished ones get a failed result that names the work.

```python
unsent = take_finished(0)  # final results of calls that already finished
for tool_use_id in running:
    content = f"{packages[tool_use_id]}: This tool call was stopped before it finished. Its outcome is unknown."
    unsent.append({"type": "tool_result", "tool_use_id": tool_use_id, "content": content, "status": "failed"})
```

The list is added to `messages` without any request. Save `messages` in the same block, even after a failure.